**Spending less when Claude Code spawns teammates**

Every word in the prompt used to start a teammate sits in that teammate's context from the beginning, on top of the CLAUDE.md file, MCP servers, and skills that load automatically. A tightly focused spawn prompt is therefore one of the recommended ways to limit the cost of Claude Code agent teams. The other two concern size and model: run few teammates, and put them on Sonnet, which is recommended for coordination tasks as a balance of capability and cost.